**Annotated session log: a data export that doesn't stall the chat**

This log follows an assistant on the Claude Messages API (`claude-opus-5-6`) with two custom tools. `export_data` starts a job on another system and takes minutes, which is the kind of tool that async tools are meant for, alongside test runs and builds. `read_schema` is fast. The wait tool (`wait`) is declared in `tools`, as async tools require, although Claude doesn't call it here.

**10:00.** The user asks for an export of the orders table. Claude calls `export_data`. The application replies at once:

```json
{ "type": "tool_result", "tool_use_id": "toolu_01", "content": "Export started.", "status": "running" }
```

*Note:* With ordinary results, Claude would get none of this turn's tool results until its slowest call returned. The running result removes that delay.

**10:00.** Claude tells the user that the export is under way and ends its turn.

**10:02.** The user asks which columns the table has. The export is still going, yet Claude can take the question. It calls `read_schema`.

*Note:* A running call doesn't lock the conversation. Claude can report on progress, respond to the user's next message and use other tools.

**10:02.** The export finishes just as the schema lookup returns. The application answers `read_schema` in the usual way and puts the export's outcome in that same message, because it's the next one being sent:

```json
{ "role": "user", "content": [
  { "type": "tool_result", "tool_use_id": "toolu_02", "content": "id, customer, total" },
  { "type": "tool_result", "tool_use_id": "toolu_01", "content": "Export finished." }
] }
```

**10:03.** Claude lists the columns and confirms the export.